A freelance consultant is taking on a new client and needs to see which accounts she can reach, open a separate space for the work, and let the client's developer connect. She checks what the MongoDB Atlas plugin for Claude offers. For organizations and projects, its marketplace listing names three tools:

```
atlas-list-orgs
atlas-list-projects
atlas-create-project
```

For access lists and database users, it names four:

```
atlas-create-access-list
atlas-inspect-access-list
atlas-create-db-user
atlas-list-db-users
```

These match the plugin's described ability to manage database users and IP access lists, and to work across a user's projects and organizations. The consultant makes her requests to Claude in natural language, for example asking for a new project and then for a database user for the developer.